The Bruno plugin for Claude, which gives Claude users a way to discover, inspect, edit, and run their Bruno API collections, leaves those collections stored as plain files. According to its marketplace listing, three kinds of content remain in that form on the user's machine: requests, folders, and environments.